Last month Amara asked Claude Code to restructure the billing module of her subscription app. It edited a dozen files around a design she did not want, and she spent as many tokens again undoing the work. Now a similar overhaul of the notifications module is due.

For complex tasks like this, she should start in plan mode before implementation. In plan mode, Claude explores the codebase and proposes an approach for her approval. She reads the proposal and sees a mistaken direction while it is still only a plan, which prevents expensive re-work when the initial direction is wrong.

If the work still drifts once implementation has begun, pressing Escape stops Claude immediately, and `/rewind` restores the conversation and code to a previous checkpoint.